Outlines around each player in a youth football club's team photos come out bunched toward the upper left. The app draws Claude's numbers straight onto the full-size upload.

Claude reports pixel positions in the image it processes, which is the upload after resizing to fit the model's native resolution. Whenever that resize happens, the numbers don't describe the original file, and the developer has two remedies.

The first, and most reliable, is to resize the photo before uploading to the exact size Claude would choose, so coordinates map one-to-one onto the image the app holds. The second, for cases where pre-resizing isn't possible, is to rescale what Claude returns, for example in Python:

```python
x_original = x * original_w / resized_w
y_original = y * original_h / resized_h
```

Here `resized_w` and `resized_h` are the resized dimensions for the model's resolution tier, before Claude pads the image to multiples of 28 pixels.